**We're weighing a move from cloud to self-hosted sandboxes for Claude Managed Agents. Our agent picks up its skills from a GitHub repo today. Does that carry over?**

No, that setup stops working on a self-hosted sandbox. Repository skills depend on the `github_repository` resource, which mounts a repository on the session so that its root `.claude/skills` directory can be scanned at session start. Self-hosted sandboxes don't support that resource. With no mounted repository there is nothing to scan, so the agent can't load repository skills at all. The feature is limited to cloud sandboxes, where Anthropic runs the session's container. If loading skills from GitHub is essential to your workflow, those sessions need to stay in a `cloud` environment rather than a `self_hosted` one.